**Which effort level suits demanding coding and agent runs?**

Demanding coding and agentic workloads are the case for stepping above the default. On Claude Opus 5, the level for that work is `xhigh`, while the default and starting level is `high`. Your own evals should decide any change to effort, the setting for how much thinking the model does. A value inherited from an earlier model should be checked again by repeating an effort sweep on those evals with Claude Opus 5.